**`bedrock:InvokeModel` and `bedrock:InvokeModelWithResponseStream` for Claude apps gateway**

These two IAM actions let the task role of Claude apps gateway on AWS call Claude models on Amazon Bedrock on behalf of signed-in developers. The role's policy has to grant both actions on two families of resource ARNs: inference-profile ARNs and foundation-model ARNs. A policy that leaves out either family makes Bedrock requests return `403 AccessDeniedException`. If the policy already covers both, check the account-level causes of that error, which are an unsubmitted Anthropic use case form and an unfinished AWS Marketplace subscription.